**First time using structured outputs with the Claude PHP SDK. Do I need to spell out JSON Schema types, or does it read my typed properties?**

It reads them. Structured outputs make Claude return JSON matching a schema, and the PHP SDK infers schema types from native PHP 8 property types:

| PHP type | JSON Schema |
| --- | --- |
| `string` | `"string"` |
| `int` | `"integer"` |
| `float` | `"number"` |
| `bool` | `"boolean"` |
| `array` | `"array"` |
| Class implementing `StructuredOutputModel` | Nested object |

```php
use Anthropic\Lib\Concerns\StructuredOutputModelTrait;
use Anthropic\Lib\Contracts\StructuredOutputModel;

class Address implements StructuredOutputModel { use StructuredOutputModelTrait; public string $street; }

class Profile implements StructuredOutputModel
{
    use StructuredOutputModelTrait;

    public int $age;
    public Address $address;
}
```

Here `$age` maps to `"integer"`, and `$address` becomes a nested object because `Address` implements the interface.